An application that wants Claude to skip reasoning altogether can't get there through effort alone, since even `low` effort only makes Claude think as little as possible. The Claude Messages API has a separate off switch for adaptive thinking, the feature that sizes reasoning per request, but not every model takes it, and Managed Agents keeps adaptive thinking always on. On a model that accepts the value, the Python SDK argument to `client.messages.create` is:

```python
thinking={"type": "disabled"}
```